**Q: As far as I know our Slack workspaces are all under the same Claude organization. Why would Claude Tag still reply "This channel is shared among several Claude workspaces, so Claude cannot respond here"?**

That message has two triggers. One is a channel shared across Enterprise Grid workspaces that are paired to different Claude organizations. The other is uncertainty: Claude Tag declines with the same text when it can't confirm that the Slack workspaces sharing the channel belong to one Claude organization. Seeing the message therefore doesn't prove that the workspaces are paired to different organizations. The remedy is the same either way, which is to continue in a channel that belongs to a single workspace, or in a DM.